**Claude Code on a monorepo: cross-package changes and ownership**

For Claude Code on a very large monorepo, Anthropic's article "The path to an AI-native SDLC" (December 2026) recommends starting with one package or subsystem, and it also covers work that goes beyond one. If a change crosses packages, the team should plan it first and keep it in one session. The article further advises that the shared setup for the monorepo be given one owner.